A print shop's order-status agent belongs to a Claude workspace set aside for production. Its developer let Helm create the connection to the shop's MCP server, then found it listed in the organization's default workspace.

The placement follows a rule of the Helm chart for MCP tunnels, which are in research preview on Claude Platform. With programmatic access and an empty `tunnel.id`, the setup component creates the tunnel in the workspace that the Workload Identity Federation rule targets. That is the organization's default workspace unless `api.wif.workspaceId` is set. Values for an install into a non-default workspace include it:

```yaml
api:
  wif:
    federationRuleId: "fdrl_..."
    organizationId: "00000000-0000-0000-0000-000000000000"
    workspaceId: "wrkspc_..."
```

The rule's service account must also be added to that workspace, because the Tunnels API authorizes against the service account's workspace memberships.